**Service account (Claude API)**

A service account in the Claude API is a named workload identity that lives within an organization. It is a non-human identity, so it stands for a workload and not for a person. Workload identity federation rules target service accounts. The beta organization endpoints represent one as a `BetaServiceAccount` object, and `POST /v1/organizations/service_accounts` creates one when called with an `org:admin`-scoped OAuth access token. A typical name is `ci-deploy-bot`.